An auction house turns consignors' descriptions into catalogue entries. Its developer has two questions before starting: must the entry format be written by hand as a schema document, and can the importer trust every reply without looking?

JSON outputs on Claude Platform accept the structure in either of two forms. It can be a JSON schema, sent in `output_config.format` with `type: "json_schema"`, or a type in the developer's language, such as a Pydantic model passed to the Python SDK's `client.messages.parse()`. Claude returns JSON that follows the schema in the response's text content block.

The importer should still have a failure path, because in rare cases a response might not match the schema. On models later than Claude 5.5, a stop reason can indicate when that has happened, so code targeting those models can inspect it before saving an entry.